**Q: What are the steps to hand-roll history compaction in a chat loop with Claude?**

There are four, as laid out in the Claude Cookbook published November 24, 2025 for chat applications without tools:

1. Track token usage after each turn.
2. When usage exceeds your threshold, request a summary from Claude.
3. Replace the conversation history with that summary.
4. Continue the conversation with the compressed context.

The manual approach is needed because the Anthropic Python SDK's `compaction_control` parameter works with `tool_runner`, which is for agentic workflows with tools. The cookbook's demo loop used a deliberately low threshold of 3000 tokens and a prompt asking for the summary in `<summary></summary>` tags. On Opus 4.6, server-side compaction is recommended, since it handles context management automatically.